**Putting names on projects in a parent-level report**

Suppose a developer groups costs by `claude_project_id` across child organizations, using the parent organization's key in Claude Platform's Usage and Cost Analytics API (project reports are in beta, header `analytics-usage-cost-2026-08-24`), and now wants to label the projects by name. The same key won't do that job. Names have to be fetched with the Analytics API key that belongs to each child organization, because the parent key is not permitted to call Get Chat Project Usage or Get Project Usage.